**`ToolAnnotations` (Python Agent SDK)**

`ToolAnnotations` is the Python Agent SDK class that carries behavioral hints about a tool, for example whether the tool modifies its environment. An instance goes into the `annotations` argument of the `tool()` decorator, which defines MCP tools. Every field on the class is optional, so an instance can set only the hints that matter. Clients shouldn't rely on these hints for security decisions.

```python
from claude_agent_sdk import tool, ToolAnnotations


@tool("greet", "Greet a user", {"name": str}, annotations=ToolAnnotations(readOnlyHint=True))
async def greet(args):
    return {"content": [{"type": "text", "text": f"Hello, {args['name']}!"}]}
```